The data retention exemption is something a company can obtain through Anthropic's Enterprise Frontier Safeguards (EFS) application on Claude Platform; EFS is in beta. It allows an organization that already has Legacy zero data retention (Legacy ZDR) to use supported Covered Models under that arrangement. Covered Models are the models that require data retention. The exemption builds on an existing Legacy ZDR setup and does not switch Legacy ZDR on for an organization that lacks it.